# Decision guide: diagnosing a broken Claude Code plugin

Anthropic's plugin-structure skill (from the plugin-dev plugin in the claude-plugins-official repository) sorts plugin trouble into four symptoms. Pick the one that matches and work through its checks.

**Is a component failing to load?** A component is a command, agent, skill or hook that the plugin supplies.
- Verify that the file is in the correct directory and has the correct extension.
- For commands, agents and skills, check the syntax of the YAML frontmatter.
- Make sure a skill's file is called `SKILL.md`, not `README.md` or any other name.
- Confirm that the plugin is enabled in Claude Code settings.

**Are paths failing to resolve?**
- Replace every hardcoded path with `${CLAUDE_PLUGIN_ROOT}`, the environment variable for references inside a plugin.
- Verify that paths in the manifest (`.claude-plugin/plugin.json`) are relative and start with `./`.
- Check that each referenced file exists at the path given.
- Test with `echo $CLAUDE_PLUGIN_ROOT` in hook scripts.

**Is auto-discovery missing things?** Auto-discovery is how Claude Code finds and loads components from the standard directories.
- Confirm that component directories are at the plugin root and not inside `.claude-plugin/`.
- Check file names against the conventions: kebab-case and correct extensions.
- Verify any custom paths in the manifest.
- Restart Claude Code to reload the plugin configuration.

**Does the plugin conflict with another plugin?**
- Give components unique, descriptive names.
- Namespace commands with the plugin name if needed.
- Record potential conflicts in the plugin README.
- Consider command prefixes for related functionality.